**Async tools leave the tool definition unchanged**

Async tools on the Claude Messages API add no property to a custom tool's definition and need no beta header of their own. The application chooses, call by call, whether to reply with a running result, a `tool_result` with `status: "running"`. Two possible policies are to answer every call of a slow tool this way, or to do so only when the tool hasn't finished after a few seconds. The wait tool must be declared in `tools` for a request that contains a running result.